**What a dispatcher restart does to existing sandboxes**

During an overnight shift, Hannah sees that the `cma-dispatcher` pod for her company's self-hosted Claude Managed Agents sandboxes has restarted. The cluster uses the GKE add-on, and afterwards some sandboxes have been replaced. She starts searching for a volume that might have lost the dispatcher's state.

No such stored state exists for nonces. A nonce is the random value, made for one sandbox alone, that the pod's `fetch` container presents on the GKE add-on to prove its identity. The dispatcher keeps nonces in memory only, so after a restart it accepts no nonce issued earlier. It handles the recovery itself: before handing work to an existing sandbox, it either gives that sandbox a new nonce or replaces the sandbox. Hannah should expect both outcomes after a restart.